"How is it supposed to know if its answer is any good?" a product manager asks while planning her team's first agent on the Claude Agent SDK. Telling it to double-check feels too vague. Anthropic's September 29, 2025 article on building with the SDK says the key is giving Claude concrete ways to evaluate its work, and it names three approaches Anthropic found effective. The first is defining rules: clear criteria for an output, with an explanation of which ones failed and why. Visual feedback is the second, meaning screenshots or renders handed back to the model for visual tasks. The third is LLM as a judge, where another language model assesses the output against fuzzy rules. The article calls defined rules the best form of feedback and describes the judge method as generally not very robust.